**Which log to read: a lookup for Claude Enterprise MCP tunnel failures**

An MCP tunnel stack writes errors in several places, and the stage at which it failed decides which one holds the answer. The Helm commands below assume the install name `mcp-tunnel`. For a research preview tunnel, they apply only on release 3.0.0 or later.

*The Helm install stopped with a hook error.* The setup Job has the message, which you look up among the setup errors:

```bash
kubectl -n mcp-tunnel logs job/mcp-tunnel-setup
```

When the Job's pod never started, fix what `kubectl -n mcp-tunnel describe pod <pod>` names. Either way, run setup again afterward. Leave the `mcp-tunnel` Secret and its namespace in place, because the Secret can contain a certificate authority (CA) that is already on the tunnel.

*A new Helm pod shows `Init:Error` or `Init:CrashLoopBackOff`.* Read the `check` container:

```bash
kubectl -n mcp-tunnel logs <pod> -c check
```

A certificate error leads to the causes of `tls handshake failed`. Any other error names a value, which you correct before applying the change.

*A new Helm pod shows `CrashLoopBackOff` with no `Init:` prefix.* Read both containers with `--previous`, fix the named value, and apply the change:

```bash
kubectl -n mcp-tunnel logs <pod> -c tunnel-client --previous
kubectl -n mcp-tunnel logs <pod> -c mcp-proxy --previous
```

*The Docker Compose tunnel client container isn't running.* From the deployment directory, take the error from `docker compose logs tunnel-client` to the tunnel client errors. If the container runs but never connects, use its `doctor` diagnostic instead:

```bash
docker compose exec tunnel-client /tunnel-client doctor --config /etc/tunnel-client/config.yaml
```

*`doctor` fails its `local proxy` check.* The useful error is in the proxy's logs and belongs with the proxy errors. On Docker Compose, also confirm that `proxy.url` in `config/tunnel-client.yaml` is `http://mcp-proxy:8080`.